A desktop support technician is looking at an inventory of company machines, some updated last week and some untouched for months. Before pushing out a new configuration, she needs to know which installations are too old for it.

The configuration is the HIPAA settings example from the anthropics/claude-code GitHub repository, a sample `managed-settings.json` and `managed-mcp.json` for limiting how session content can leave a developer's computer. Its README sets two minimum versions:

- Claude Code v2.1.285 or later.
- Claude Desktop v2.19675.0 or later, for the Code tab and Cowork.

The second minimum matters because the settings file also governs local sessions in the Code tab of Claude Desktop and, by default, Cowork. The technician checks each machine against whichever minimums apply to the software on it and updates anything below them before she deploys the files.